A bad credential or an offline Model Context Protocol (MCP) server goes unnoticed at the moment a Claude Managed Agents (beta) session is created. The session comes up anyway, and the developer can still interact with it. This happens because creation skips any check of whether MCP servers respond or accept their credentials, although a host disallowed by `limited` networking or an MCP connector turned off by the organization does block creation. An application that needs to learn about a broken MCP server should watch for the event that carries the problem, which is `session.error`.